**Checks to run before connecting a server to Claude**

Three questions deserve answers before an MCP server is added to Claude as a custom connector by its URL. Does the server follow the protocol? Does its auth flow work when exercised? Do its tool schemas look as intended? A developer can examine all three without involving Claude by pointing one tool at the running server: the MCP Inspector.